The on-demand webinar "Claude in Microsoft Foundry: Tool Integrations in Practice" covers how five tools work on Claude in Microsoft Foundry hosted on Azure. The five are tool search, the MCP connector, web search, web fetch, and structured outputs. In the session's example agent, tool search picks the right tool, the MCP connector is the route for calling an external tool, and structured outputs shape the result that is returned. Viewers also learn how to confirm that their own setup is correct.